**What do I need from an org Owner for the Cowork HIPAA setup?**

*Question:* I'm IT, not an Owner in our Claude organization. What will I be blocked on?

Three tasks in setting up Cowork (local mode), which is Cowork running locally in Claude Desktop, need an Owner of the Claude organization on Claude Enterprise:

1. **Your organization ID**, which goes into the Claude Desktop policy, the settings your device management tool installs on each computer.
2. **The network setting for Cowork**, used to limit network access for Cowork shell commands.
3. **Checking that Cowork is on** after the HIPAA configuration is applied, since applying it can turn Cowork off.

Arrange these requests early, while you are still preparing computers.